Reviewing the Claude Enterprise MCP tunnel for a construction firm's project tracker, an Owner finds a certificate authority (CA) under **Certificates** that no one on the team recognizes. She revokes it and considers the cleanup done.

An entry that nobody can account for calls for more. The team should also follow the procedure for responding to a compromised tunnel, and this holds even after the Owner has revoked the CA.

One explanation is accepted: a single entry for a CA that an install lost counts as accounted for. That exception ends if the lost CA's key could be exposed.

The tunnel's page is under **Organization settings > Tunnels** in claude.ai. Research preview tunnels are covered by these instructions only on release 3.0.0 or later.